An IT administrator approved a Model Context Protocol (MCP) server in spring. Months later its tools look different, and she cannot decide whether that counts as a routine update or calls for a fresh review.

The MCP Security Interest Group calls this runtime drift: tool, schema or behavior changes after a server has been approved, and whether such changes are versioning, re-approval or security events. Its discussion agenda lists the topic as "Runtime drift: `list_changed` semantics after approval". The status is open and no champion is assigned, so she will find a discussion under way and not a settled answer. Her experience belongs in the `#security-ig` channel on the MCP Contributors Discord, where anyone can add topics to the monthly call's agenda. The group is looking for contributors who engage with proposals and help drive work forward.